**Moving from an API key to a claude.ai sign-in for cloud review**

Credentials such as `ANTHROPIC_API_KEY` take priority over a `/login` sign-in in Claude Code, so a developer who wants to switch to a claude.ai account has to clear them first. After unsetting the key or any similar credential, restart Claude Code and then run `/login` with the claude.ai account. One feature that needs this switch is ultrareview (`/code-review ultra`), a multi-agent review in research preview. It executes on Anthropic's infrastructure as a cloud session, and for that reason it requires claude.ai authentication.